Execution of a settlement, issuance of an order and filing of a dismissal are examples of events that mark the real end of a litigation matter. The day on which the matter actually ended in this sense is what gets recorded at closing as its resolution date. That definition comes from matter-close, the skill for closing matters in the litigation-legal plugin of Anthropic's claude-for-legal repository on GitHub.